Grant-rfp-writer, part of Anthropic's small-business plugin, directs Claude to build the compliance matrix before writing any prose. The compliance matrix lists every requirement of the solicitation, maps each one to a section of the response, and gives it a status. The skill's reasoning is that a missing required form scores zero regardless of the narrative's quality, and that evaluators are usually required to reject such a submission rather than allowed to overlook the gap.